The `certificates` block of `values.yaml` in the Helm chart for a Claude Enterprise MCP tunnel tells the tunnel stack how its proxy gets a server certificate. It holds one of three keys, each naming a Kubernetes Secret. `setupTokenSecret` selects the setup token option, `caSecret` selects your own certificate authority (CA), and `serverCertSecret` selects your own server certificate.

```yaml
# Use one of these three blocks
certificates:
  setupTokenSecret: tunnel-setup
---
certificates:
  caSecret: tunnel-ca
---
certificates:
  serverCertSecret: tunnel-tls
```